**Q: Our Claude Enterprise org got a deprecation date for separate chat and Cowork. After it passes, how do I keep someone off the unified version, and what can I still restrict?**

To keep a member off unified Claude (chat and Cowork combined) after that date, remove Chat from all of their custom roles. The cost is significant: doing so removes their chat access entirely. Leaving Chat in even one of their roles gives them unified Claude, including its agentic capabilities.

If losing chat is too much, you can narrow what the member does instead. Custom roles can still limit connectors, scheduled tasks, Computer access, and Claude in Chrome after the deprecation date. These controls apply to members whose role is set to "Custom."